A contractor named Dale wrote a plugin that bundles a dataset he received from a former client, and he is unsure whether he still has permission to distribute it. Before he sends it to an Anthropic directory, he needs an answer. Under the Anthropic Software Directory Terms, which govern MCP servers, Skill folders, plugins, apps and other items submitted for listing, the act of submitting is a promise. Dale would represent and warrant to Anthropic that he has all necessary rights to provide the plugin to users and to grant the rights set out in the terms, and that he will maintain those rights, so holding them only on submission day is not enough. He would also warrant that any information he gives Anthropic is accurate and up-to-date. Until the dataset question is settled, Dale cannot truthfully make the first promise.